Site preferences count as basic functionality on Anthropic's websites, so the four first-party cookies with a preferences purpose are necessary cookies that visitors cannot refuse. A lifespan of 1 year is common to all four. The one limited to claude.ai is `user-sidebar-visible-on-load`. Two cover both anthropic.com and claude.ai: `lastActiveOrg` and `console-sidebar-expanded`. The only one that also covers console.anthropic.com, besides those two domains, is `CH-prefers-color-scheme`.